One hundred twenty-five US dollars of member spend shows up as `"12500"` in a Claude Enterprise cost report, because money is written as a decimal string of minor units such as cents. To know which minor unit a row uses, read its `cost.currency`. The figure itself is `cost.amount` in the Usage and Cost Analytics API. Caps use the same format, so the `amount` you send to or read from the Spend Limits API is also a decimal string in minor units.